**What does the Postman plugin for Claude actually let me do?**

The Postman plugin, listed in the Claude plugin marketplace on claude.com, lets you work with Postman from your agent. Its listing names six kinds of work: bootstrapping a repository's Postman setup, mocking an API before it has been implemented, running collection and governance checks in CI, monitoring a live endpoint, deploying and debugging Postman Flows, and publishing generated API documentation. That range covers an API that exists only as a plan as well as one that is already running. You install it from the plugin's marketplace page through the "Add to Claude" link.